**Lifetime of an MCP tunnel connect token (Claude Enterprise)**

*Connect token: what does it do, how long does it last, and how do I renew it?*

A connect token is the credential that allows a tunnel client, running as part of your tunnel stack, to connect to a Claude Enterprise MCP tunnel and receive the requests sent through it. There are three lifetime options: 90 days, 180 days, or 365 days. An Owner or Primary Owner chooses among them in claude.ai.

Renewal takes two steps. First, an Owner creates a fresh connect token for the same tunnel. Then you replace the old token with the new one. Finish both steps before the expiry date, since requests fail once the connect token has expired.